**Running your own step at the right moment**

Kofi maintains an open-source library. Each time he opens Claude Code he runs a setup script by hand, and he keeps reminding himself to run a check before Claude uses a tool.

The `hooks` setting automates both. Hooks run your own commands, prompts, agents, HTTP requests, or MCP tools at points in Claude Code's lifecycle, such as when a session starts or before a tool call. The key is unset by default, so no hooks run until someone adds them.

`hooks` can go in any settings file: user (`~/.claude/settings.json`), project (`.claude/settings.json`), local (`.claude/settings.local.json`), or the managed settings an organization deploys. Hooks merge across all four. Kofi can keep his personal setup hook in user settings and put the shared check in project settings, and both apply when he works in that repository.